**How to complete "Creating Your Loop Scenario"**

"Creating Your Loop Scenario" is the exercise in the Description-Discernment loop lesson of Teaching AI Fluency, a Claude Academy course for instructors. It takes an estimated 10 minutes and helps you produce a concrete lesson plan for teaching that loop, which is the craft of building shared context with AI through sustained conversation.

**Before you begin.** Return to the AI conversation that you used for Exercise 2 of the course. This exercise continues that conversation and reuses its scenario.

**Steps**

1. Tell your AI partner that you are now designing a lesson focused on the Description-Discernment loop, based on the same scenario as the previous exercise.
2. Talk through with the AI the need to shift from the Delegation-Diligence loop, which sets strategic direction, to the Description-Discernment loop.
3. Build lesson elements together with the AI. These should let students explore how their descriptions evolve through Discernment and iteration. The descriptions are of three kinds: Product (what is being created), Process (how it is being approached), and Performance (how the human and the AI interact).
4. Decide how students will keep a record of their shared context with the AI as it develops.

**Afterwards.** The lesson closes the exercise with two reflection questions. The first asks which approaches suit the learning objectives that you have for your students. The second asks which approaches suit your own teaching style and preferences. Go through the elements that you drafted in steps 3 and 4 with both questions in mind.